Claude Managed Agents, Anthropic's fully managed agent harness in beta, gained webhooks on May 6, 2026. Their event types include session lifecycle events and vault lifecycle events. That day's release also added filtering and sorting options: sessions became filterable by status, and events became filterable by type as well as by creation time.